**`invalid_grant` and `invalid_scope` in the operator's tests**

`invalid_grant` and `invalid_scope` are the results that the operator of a self-hosted Claude Managed Agents deployment expects when testing an authorization server's handling of workload authorization grants. Those tests exercise only two checks, the one on `agent_id` and the one on `scope`. The administrator confirms the remaining checks in the server's configuration. In addition, a self-signed grant or a self-signed client assertion must fail on its signature.